A platform team lead is launching a new service next week and wants a shared view of it in Sumo Logic. First he has to learn whether a similar view already exists. If one does he would rather adjust it, and if not he needs a new one.

The Dashboards capability of the Sumo Logic plugin for Claude supports four operations: create, retrieve, list and update. Each has its own tool:

```
dashboards___createDashboard
dashboards___getDashboard
dashboards___listDashboards
dashboards___updateDashboard
```

Asking Claude in natural language, he can start with `dashboards___listDashboards` to see which dashboards exist and `dashboards___getDashboard` to retrieve a likely candidate. From there, `dashboards___updateDashboard` changes an existing dashboard, and `dashboards___createDashboard` makes a new one.